An IT administrator, Farid, receives a ticket: a marketing manager wants to link the company's measurement platform to Claude. Before approving, he needs three answers. How does sign-in work, what can the user reach, and how is the link shut off later?

For the Lifesight connector for Claude, authentication uses OAuth. Access follows the Lifesight account's workspace membership and permissions, so what the manager reaches through Claude is governed by the workspaces and rights her Lifesight account already has. The connection can be revoked in Lifesight.

Farid can write his reply from those three points. The manager signs in with OAuth, her existing Lifesight membership and permissions set the scope, and if the link is no longer wanted, she revokes it in Lifesight.